Setting **Assignment required?** to **No** reopens Claude's Microsoft 365 connector to everyone in a Microsoft Entra tenant after an administrator limited it to assigned people or groups. The property sits under **Properties** for each app in **Enterprise applications** in the Microsoft Entra admin center. Change it on both of the connector's apps, **M365 MCP Server for Claude** and **M365 MCP Client for Claude**.